**Claude Opus 5.6 costs the same as Claude Opus 5.5, so can't I just swap the model ID in production and watch the logs?**

Test in a development environment first. That is the final item on the Claude Opus 5.6 migration checklist for Messages API code, and it applies to every starting model. Changing only the model ID to `claude-opus-5-6` can make requests that work today return a 400 error. From Claude Opus 5.5, prices match and your thinking and tool choice settings carry over, but two early checks remain: the data retention requirement, and whether your code edits earlier turns. Switch production traffic after development testing is done.